**Q: How do I recognize that a message came from a scheduled task firing? Claude Agent SDK, TypeScript.**

Inspect the message's origin. `SDKMessageOrigin`, the type that describes where a message came from, has a `task-notification` member. Version 0.3.214 of the TypeScript SDK gave that member an optional `subkind: 'scheduled-trigger'`, which marks deliveries that are the fired prompt of a user-configured scheduled task. Because `subkind` is optional, a task notification may arrive without it. Compare against the exact value as well, since 0.3.224 added another one, `'peer-send-message'`, for notifications raised by a cross-session `SendMessage`.